You may want a test workspace on Claude Platform on AWS to stop spending well before your usage tier's monthly cap. Sign in to the Claude Console with the Admin role, open `platform.claude.com/spending/spend-limits`, and make sure an email recipient is in place, which every limit needs. Under **Workspace limits**, select the workspace from the dropdown menu, then click **Set limit** or **Adjust limit** beside **Monthly spend limit**. The amount is in US dollars at list prices. The same buttons under **Organization limit** create an organization spend limit.